After reading a seller's materials, a deal lawyer turned investor senses that something is off but cannot yet turn the feeling into questions for tomorrow's meeting.

Step 4 of the `dd-meeting-prep` skill addresses this. The skill, which sits in the private-equity plugin of Anthropic's anthropics/financial-services repository, tells Claude to flag specific areas to dig into, based on what is known. It names five red flags:

- inconsistencies in the CIM (confidential information memorandum) or the financials;
- customer concentration or churn signals;
- management team gaps or recent departures;
- unusual accounting treatments;
- missing items in the data room, where the deal documents are shared.

Because the flags rest on what is known, her answers about prior meetings, data room findings and key concerns matter. The flagged items appear in the prep document as specific points to probe.